A successful first connection doesn't prove that a Claude Enterprise MCP tunnel has room for another pod. With more than 4 pods or hosts running the tunnel stack at the same time, one can get in initially and be turned away when it reconnects later. A change can also add one to the total, which is why three is the most to run, summed over every cluster and host. Each such pod or host counts as a tunnel client.